`<use_interesting_fonts>` is the typography block of `FRONTEND_AESTHETICS_GUIDE.md`, a prompt guide in Anthropic's archived `riv2025-long-horizon-coding-agent-demo` repository. It instructs Claude to "Select distinctive, unique typography that matches the design context." Generic choices are to be avoided, and the block names Inter, Roboto and Arial as examples, followed by "etc." It also urges Claude to push itself toward font choices that are both interesting and appropriate to the design.